**I pushed a saved SSH connection to my team's machines. Where in Claude Desktop can I see whether it landed?**

Go to a computer that received the managed settings, restart Claude Desktop, and open the environment selector in the **Code** tab. That selector is where the effects of the SSH settings keys show up. A connection deployed through the `sshConfigs` key in Claude Code's managed settings is listed by its name under **SSH** or **Other machines**. When the name isn't visible right away, open the **SSH**, **More**, or `Show <count> more` row before concluding that the setting failed.